**Q: Is there a keyword or trigger phrase that makes Claude fire an MCP tool? I want to put it in our user guide.**

No phrase is required. With a Model Context Protocol (MCP) server attached through the MCP connector (beta, Claude Messages API), a supported model such as `claude-opus-5-6` calls a tool when the user's request maps to the capability that the tool describes. The mapping can be explicit: "search Jira for open bugs" names both the service and the action. It can also be implicit: with a Jira server attached, "what's blocking the release?" never mentions Jira yet still matches what the tools do. Your guide can show one example of each kind.